**What an MCP tool should say when the outcome is unknown**

Silence from an API leaves a data-changing MCP tool unsure of what happened: the change might be saved, or it might not. Another attempt by Claude could then repeat the change, such as booking a room twice. The tool should be open about the uncertainty in its error text. For a room booking tool, suitable wording is "The booking may or may not have gone through. Do not retry or book another room. Ask the person to check." An error message of this kind tells Claude to hold off on retrying and hands verification to the person.